`terraform destroy` targeted at two resources ends Anthropic's access to a Claude Enterprise Frontier Safeguards (EFS) Amazon S3 bucket by removing only the seven roles and their policies:

```bash
AWS_REGION=us-east-1 terraform destroy "-target=aws_iam_role.anthropic" \
  "-target=aws_iam_role.transcripts_and_review" \
  -var "bucket_name=<bucket name>" -var "organization_id=<organization id>" \
  -var "region=us-east-1"
```

Use the region and values you applied with, adding `user_profile_id` if you passed it. The bucket, lifecycle rules and key remain, so transcripts and review files still expire, and retained data stays until you delete it. Applying later with the same values recreates the roles.